**Does the Claude Code `Stop` hook cover every way a turn can end?**

I record the end of each turn with a `Stop` hook and want to be sure that API errors and interrupted turns are handled too.

**Answer:** Claude Code splits the end of a turn across three hook events, each with its own trigger:

- `Stop` fires when Claude finishes responding.
- `StopFailure` fires when an API error ends the turn.
- `Interrupt` fires when an interrupt ends the turn of the main conversation.

For a record of all three endings, add each name as its own key in the `hooks` object of your settings file and point them at your script. Keep in mind that `Interrupt` is defined for the main conversation's turn.